**I've got a work account and a personal account, and I'd love to use both with Claude Code on the same laptop. Is there a tidy way?**

Give each account its own configuration directory. Claude Code uses `~/.claude` by default, and the `CLAUDE_CONFIG_DIR` environment variable points it somewhere else. A shell alias makes that convenient:

```bash
alias claude-work='CLAUDE_CONFIG_DIR=~/.claude-work claude'
```

Running `claude` uses the default `~/.claude`, while `claude-work` uses `~/.claude-work`, so the accounts can run side by side. Since settings, session history, and plugins are all stored under the configuration directory, each account keeps its own set. Use the shell for this, or user or managed settings, because the variable is ignored in project and local settings.